A risk officer at a freight railway schedules one security review each year. With talk of attackers using AI, he wonders whether an annual check is still frequent enough.

Brad Medairy, President of National Cybersecurity at Booz Allen, argues for ongoing review. In Anthropic's article of October 6, 2026, he said: "Our research shows that frontier models have the ability to autonomously execute the full cyber kill chain." The claim rests on Booz Allen's own research and concerns frontier models in general.

From that finding Medairy drew a conclusion about cadence: "Organizations must operate continuous cyber security reviews and defenses to keep pace." Booz Allen's cyber practice works to close the speed gap between AI-powered adversaries and traditional cyber defenses, which includes running red-team exercises and building defenses for customers. The company also used Claude Mythos Preview through Anthropic's Project Glasswing program for defenders.